**Q: How worried should I be about disk space on the host running agentpolicy?**

Enough to plan for it. The openshell-policy README in anthropics/claude-quickstarts says that with a full disk `agentpolicy stop` still halts what is running and reports that the stop is not recorded, while everything else that writes the ledger fails. It advises keeping `state/` on a volume of its own and watching it. Two things make it grow: allowed requests are logged without a cap, and each connection to a host that no rule names adds a `gateway_draft` line to the ledger without counting toward the breaker, the setting that stops a session after repeated rejected proposals.